**After a server restart, what should the next request contain?**

An application restarts and must continue conversations from its database. For Claude models with preserved thinking, the next Claude API request should repeat the old `system`, the old `tools`, and the old `messages` with identical values, so the database has to hold the exact payloads sent and received. That is all a resumed conversation is. If the goal is to steer a copy somewhere new, leave the shared history alone and put the new direction in the copy's first new user message or a system message following it. This is a fork.